Samuel, a policy officer at a transit authority, has a long memo with reviewers' comments in the margin, tracked edits throughout, and an empty heading where the executive summary should go. Copying the text into a chat would leave the comments and revisions behind.

Claude in Word, part of the Claude add-in for Microsoft 365, drafts, revises and reformats text in place. It works with comments and tracked changes, and it pulls context from connected sources to ground a draft. For the missing summary, Samuel can ask:

```
Draft the executive summary based on the body of this memo and the source data referenced in the appendix.
```

The prompt points Claude at both the memo's body and the data behind it, and the drafting happens in the Word document Samuel already has open.